# Decision Guide: Which Zoom Meeting SDK Pointer Fits the Question?

The partner-built Zoom plugin in Anthropic's knowledge-work-plugins GitHub repository has a `meeting-sdk` skill, and its page "Meeting SDK (iOS) Pointers" names three questions that commonly come up on forums about the iOS Zoom Meeting SDK. This guide pairs typical situations with what that page advises.

**If the question is whether to customize the UI or use the default UI:** this is one of the three common forum questions. The advice is about order. Begin with the default UI, and stay with it until basic join/start works.

**If the question is which permissions or entitlements the camera and microphone need:** this is also on the list of three. The related practical guidance is to confirm the camera and microphone permission flows.

**If the question is how to initialize the iOS Meeting SDK:** this completes the list of common questions. The pointers page itself is only a quick starting point, and it tells readers to start with the iOS skill file, `../ios/SKILL.md`.

**If the app is for Android:** go to `android.md` in the same references folder, which gives the Android equivalents of the iOS pointers.

**If the trouble concerns auth or signatures:** read `authorization.md` and `signature-playbook.md`. These two files cover auth and signature concepts that are shared across platforms, so they apply beyond iOS.

The file names from the page's "Next" list, in the order given, are:

```
android.md
authorization.md
signature-playbook.md
```